**"Upgrading from research preview" versus the setup repairs**

"Upgrading from research preview" is the procedure for a research preview MCP tunnel whose release is older than 3.0.0; contacting the Anthropic account team is the alternative. The Claude Enterprise setup repairs cover such a tunnel only once it is on release 3.0.0 or later. Any one of three signs on the tunnel's claude.ai page marks it as research preview: a **Beta** badge, **Beta token**, or the absence of a **Connect tokens** section.